**Budgeting for Claude Opus 5.6: price direction by starting model**

A cost forecast for moving Messages API traffic to Claude Opus 5.6 depends on the model being replaced. Prices can stay level, fall or rise, and each case brings behavior changes that belong in the same plan.

*Level.* Claude Opus 5.5 and Claude Opus 5.6 have the same prices. Thinking and tool choice settings carry over, so the early work lies elsewhere: confirm that you meet the model's data retention requirement, and find out whether your code edits earlier turns of a conversation.

*Lower per token.* Teams on Claude Opus 4.8 or Claude Opus 4.7 pay less for each token on Claude Opus 5.6. They also get a model whose thinking is always on, which cannot be forced to call a tool, and whose default effort is lower. Effort is the level you lower to get less thinking.

*Lower per token, with a caveat.* From Claude Opus 4.6 the per-token price also drops, but identical text can take more tokens on Claude Opus 5.6, so old token counts may understate the new ones. Thinking is always on, and thinking budgets and sampling parameters are rejected.

*Higher.* Input and output both cost more than on Claude Sonnet 5 or Claude Sonnet 5.6. Coming from Sonnet 5, you can no longer disable thinking or force a tool call, and the default effort falls. Coming from Sonnet 5.6, thinking and tool choice settings survive and both models default to `medium` effort; what remains is the data retention requirement and the replacement of any Sonnet model named as an advisor or a fallback.

These are headline differences, and most of these starting models have further changes on their migration checklists.